**Q: I've maintained dashboards where old records broke after a schema change. What does the claude-for-manufacturing Quality Register page do with a row written under an earlier version of the contract?**

The page reads the fields it knows and treats the rest as absent. Each quality register record in the claude-for-manufacturing plugin, one row per nonconformance report (NCR), carries a required integer `contract_version`, written by both the `ncr-writeup` and `root-cause-capa` skills. When that number is older, the quality register record contract sets this behavior per the contracts README, the file holding the rules that govern every handoff contract in the plugin. The quality register record contract itself is at version 1.